One folder per skill, placed one level below `.claude/skills` at the repository root, is the layout that Claude Managed Agents (beta) looks for when a session mounts a GitHub repository. A review skill would go in `.claude/skills/code-review/SKILL.md`. Helper files travel inside the same folder, so a script at `.claude/skills/release-process/scripts/run_checks.sh` can accompany `.claude/skills/release-process/SKILL.md`. The match is exact, and the general pattern to follow is `.claude/skills/<skill-name>/SKILL.md`.